**Model aliases in Claude Code on Claude Platform on AWS**

A model alias such as `opus` is a short name that Claude Code resolves to a specific model version. When Claude Code runs against Claude Platform on AWS, the Anthropic-operated Claude API with AWS authentication and AWS Marketplace billing, an alias resolves to the built-in default that Claude Code keeps for that provider. Those defaults can lag the newest release, so `opus` does not always mean the latest Opus model. Full model IDs need no translation for this provider: Claude Platform on AWS accepts the same IDs as the direct Claude API.